**Do I have to rewrite every `output_format` when moving to 1.x?**

I heard `output_format` was removed from the `anthropic` Python SDK, so I was about to replace all uses, including ones where I pass a Pydantic class.

**Answer:** Leave the class ones alone. Passing a type (a Pydantic model or class) stays valid in 1.x on the `parse()`, `stream()` and `tool_runner()` helpers and on the non-beta `messages.count_tokens()`. It is the only form those helpers still take. With a Pydantic model named `Order`, this needs no edit:

```python
client.beta.messages.parse(..., output_format=Order)
```

Judge each call by its value. A class name stays, whereas a dict literal like `{"type": "json_schema", ...}` migrates to `output_config={"format": {...}}`.